**`char_location` citations in a four-block Claude extraction response**

`char_location` is the citation type for plain text in the Claude API. This example response extracts `grass_color` and `sky_color` from "The grass is green. The sky is blue.", titled "My Document", in a request to `claude-opus-5-6`. The two label blocks are uncited, and each value block has a citation.

```json
{
  "content": [
    {"type": "text", "text": "grass_color: "},
    {"type": "text", "text": "green", "citations": [
      {"type": "char_location", "cited_text": "The grass is green. ",
       "document_index": 0, "document_title": "My Document",
       "start_char_index": 0, "end_char_index": 20}]},
    {"type": "text", "text": "\nsky_color: "},
    {"type": "text", "text": "blue", "citations": [
      {"type": "char_location", "cited_text": "The sky is blue.",
       "document_index": 0, "document_title": "My Document",
       "start_char_index": 20, "end_char_index": 36}]}
  ]
}
```